**How to Compare One Question Across Venues with Lukka Prediction Markets Data MCP**

Lukka Prediction Markets Data MCP is a Claude marketplace connector for prediction market data. This walkthrough combines the typical uses that its listing names into one research session.

**Step 1: See what exists.** Ask Claude for markets on your topic or for a specific event. The connector answers with structured data, including events and their outcomes.

**Step 2: Look for related markets.** The connector applies embedding-based similarity, a comparison of numerical representations of content, to surface related markets on the same underlying question.

**Step 3: Compare implied probabilities.** An implied probability is the likelihood of an outcome that a market's price suggests. Venues such as Kalshi and Polymarket are normalized behind one interface, so a question listed on two platforms can be read side by side. The returned data includes current and latest pricing with bid/ask, the quoted buying and selling prices.

**Step 4: Check activity.** Open interest, the positions still outstanding, is part of the data, along with traded volume and trade counts over 1-hour and 24-hour windows. Measuring open interest and volume trends is one of the named uses.

**Step 5: Track how pricing moved.** Request a price history. It comes back per outcome in OHLC form, which stands for open, high, low and close.

**Step 6: Put the numbers in context.** The listing describes market-implied odds as a signal to use alongside other research.